Front-desk staff at a veterinary clinic chain handle bookings, refills, boarding, billing and much more. The developer has written 26 separate instruction folders for Claude and wants to attach the whole pile to every API call.

Those folders are Agent Skills (directories holding a `SKILL.md` file and any bundled resources), and a single Claude API request supports a maximum of 20 of them. A role that needs 26 has two ways to fit. The developer can consolidate, merging narrow Skills such as three boarding-related ones into one broader Skill, provided evaluations confirm equivalent performance. The alternative is routing: the application works out the task type first, then sends billing requests with the billing Skill set and scheduling requests with the scheduling set, each holding 20 Skills or fewer.